Once a photography studio's app has saved the portrait session Claude requested, its code appends a plain sentence to the chat: "Done, event evt_123 created." Nothing in that sentence ties it to the call it answers.

The Claude Messages API has a content block for this purpose, `tool_result`. It goes inside a message with the `user` role. Its `tool_use_id` must match the `id` of the earlier `tool_use` block, the block in which Claude asked for the tool. In Python, where `tool_use` is that earlier block:

```python
import json

result = {"event_id": "evt_123", "status": "created"}
result_message = {
    "role": "user",
    "content": [
        {
            "type": "tool_result",
            "tool_use_id": tool_use.id,
            "content": json.dumps(result),
        }
    ],
}
```

Here `json.dumps` turns the studio's dictionary into a string for `content`. Copying `tool_use.id` directly, rather than using the event's own ID, keeps the match exact.